**No error, but plain text never pauses: check the model**

An older Claude model takes a request with resumption enabled and raises no complaint, yet a long text-only answer stops with no token to continue it. Earlier models can pause at one kind of point only, immediately following a server tool call or result. Switching to Claude Opus 4.8, or to a Claude 5 or later model, gives a supported model on the Claude API. On a cloud platform, confirm the model first, since fewer might be supported there. The feature in question is Resumable Messages, currently in beta.